An operations engineer noticed that his Claude Code plugin sometimes sent a deployment tool a misspelled environment name. His fake tool answered happily anyway, so the test looked fine.

The `expect` frontmatter key of a mock file in Claude Code plugin evals (`claude plugin eval`) catches bad arguments. A mock file is a `<tool>.md` under `mocks/<server>/` that answers one MCP tool. `expect` is unset by default. When set, it is a map from dotted input paths to one of these:

* a type name such as `string`, `number`, `boolean`, `array` or `object`
* a `/regex/`
* a literal
* a list of allowed literals

He maps the environment path to the list `[staging, production]` and the replica count to `number`. A call that violates the guard aborts the run with score 0. The run is reported as `aborted`, along with the server, the tool and the reason.